Receive, investigate, respond: an organization on Enterprise Frontier Safeguards (EFS) needs people who will do these three things whenever Anthropic sends over something that automated safety monitoring has flagged. The work falls to the organization's own team because Anthropic Human Review is always off with EFS, which is Anthropic's beta Zero Data Retention offering for Claude's most capable models, such as Claude Fable 5.2. The flagged items that arrive for this review are called Safety Cases.